`overloaded_error` is an error event that a streaming Claude API response can deliver during periods of high usage. Its counterpart in non-streaming contexts is HTTP status code 529. The evaluation set of the Claude Cookbook's retrieval augmented generation guide, published July 2, 2024, gives this pairing of the streaming event with the HTTP code.